**Limits of the Location metadata switch**

The **Location metadata** switch in **Settings > Privacy** of Claude Desktop on third-party platforms (3P), version 20.10192.0 or later, stops the app from telling Claude the user's time zone when it is off. One exception applies: Code sessions on an SSH host that the user started before the change. There is also another path to the same information, because in a task or a Code session on the user's computer, Claude can still find out the time zone from that computer's clock.